**Which `access_type` to use for a customer applying to Anthropic for EFS**

*Customer applies directly to Anthropic for EFS, no user profile yet. What do I set when creating it? We use Go and the CLI.*

Create the user profile with `access_type` set to `application`. That's the value for a customer who applies to Anthropic for Enterprise Frontier Safeguards (EFS) and has no profile so far. The field's spelling depends on the tool: Go and C# call it `AccessType`, Java and PHP call it `accessType`, and the CLI flag is `--access-type`. Also ask whether this customer serves Claude to customers of their own, because in that case you use two user profiles for them instead of one.